Claude Cowork offers administrative controls for Teams and Enterprise use. According to Anthropic, admins can set access by team, manage spend limits and control tool permissions by department. Activity in Cowork streams to the organization's SIEM (security information and event management system), and OpenTelemetry is the means by which that activity is delivered.